**Looking up the details of one preprint in Claude**

Once a particular preprint has caught a researcher's attention, the follow-up questions are often how to contact the corresponding author, who funded the work, which license applies, where the PDF is, and whether a peer-reviewed journal has since published it. Claude's bioRxiv connector answers all of these, and supplies the complete abstract too, through a single tool named `get_preprint`.